The `alg` value in the header of a Sign in with Claude (beta) ID token names the algorithm that signed it, ES256 or RS256. It is the value to inspect when a library or service rejects the token. Compare `alg` with the algorithm that the library or service expects, and if the two differ, there is an algorithm mismatch to fix.